**The `relay authenticated` log message**

`relay authenticated` is a message in the log of the tunnel client, the component of a Claude Enterprise MCP tunnel stack that connects to Anthropic. It shows that Anthropic accepted the connect token, one of the tunnel's tokens. Search the log for it to verify the tunnel after setting up an HTTP forward proxy. A client that connects directly also passes this check, so use the `doctor` command to confirm the route itself.